# How to read, search and write a claude.ai Project with the `Projects` tool

The TypeScript Agent SDK describes a built-in tool named `Projects`, typed as `ProjectsInput`. It operates on the claude.ai Project attached to the session. One field, `method`, is required, and it decides which of five operations runs.

**1. See what the Project holds.** `project_info` returns the project's metadata together with its list of docs.

```typescript
const info: ProjectsInput = { method: "project_info" };
```

**2. Search the knowledge base.** `project_search` runs the text in `query`. You get at most five hits unless `n` sets another cap, since `n` defaults to `5`.

```typescript
const search: ProjectsInput = {
  method: "project_search",
  query: "launch checklist",
  n: 10,
};
```

**3. Open a single doc.** `project_read` takes the doc's `path`.

```typescript
const read: ProjectsInput = { method: "project_read", path: "checklist.md" };
```

**4. Save a result.** `project_write` creates a doc at `path`, or replaces the one already there. Supply exactly one body: `content` for inline text, or `local_path` for a file that sits inside the working directory. Set `present_to_user: true` when the doc is the deliverable the user needs to see.

```typescript
const write: ProjectsInput = {
  method: "project_write",
  path: "launch-summary.md",
  local_path: "out/summary.md",
  present_to_user: true,
};
```

In this call `path` is the location in the Project, while `local_path` names the file on disk that provides the text.

**5. Remove a doc.** `project_delete` deletes the doc identified by `path`.

```typescript
const remove: ProjectsInput = { method: "project_delete", path: "draft.md" };
```